ERP scope settings in the Claude for Manufacturing plugin each have a fallback. With plant parts and locations unset, `data-consolidate` and every ERP reader report "scope not set" as a gap, pull nothing whose scope they would have to guess, and offer the item prefix they saw as a question. With the part revision location unset, the revision check in `supplier-quote-request` and `quote-build` says where it looked, and the hard stop holds. With no work order source set, `data-consolidate` takes work orders from the ERP and, where it returns none, says so once rather than reporting every MES row unmatched.